The Claude Android widget, a home screen shortcut to Claude's core features, is available on Android 8.0 Oreo and above. On a device running Android 8.0 or any later version, the widget can be placed on the home screen, where it offers three quick-access buttons: one for a new chat, one for the camera, and one for voice dictation.